In Claude Managed Agents, `workspace_human_review_disabled` identifies a workspace that can't run sessions while Anthropic Human Review is off. (Anthropic Human Review is the step where a small team at Anthropic can review what automated safety monitoring finds.) The code usually arrives in a 400 error, either when a session is created or when a message is sent to one. It doesn't always appear: in some workspaces the request goes through and the failure comes later, when the session runs. Using a workspace with Anthropic Human Review on avoids these limits.